**Q: OK, I've submitted my batch to Claude from Java and have a `MessageBatch` variable. How do I wait until it's done, and how can I see how many requests worked?**

Poll the Message Batches API: sleep, fetch the batch again, and stop when its processing status is `ENDED`.

```java
while (!batch.processingStatus().equals(MessageBatch.ProcessingStatus.ENDED)) {
    Thread.sleep(60_000);
    batch = client.messages().batches().retrieve(batch.id());
}
System.out.println("Succeeded: " + batch.requestCounts().succeeded());
```

This example checks once a minute. Reassigning `batch` to the result of `retrieve` is what lets the loop see the new status. The comparison uses `equals` because the Java SDK's `processingStatus()` returns a class and not an enum. After the loop, `batch.requestCounts().succeeded()` gives the number of successful requests.